**Logging total spend at the moment a capped session stops**

To record what a Claude Managed Agents (beta) session had consumed when its budget paused it, keep the previous event in hand while reading the event stream. Pausing threads announce themselves first through `session.thread_status_idle` with `budget_reached`. The sequence closes with `session.status_idle`, also carrying `stop_reason` `budget_reached`. The event directly ahead of that closing one always holds the cumulative usage and the list-priced cost, and its type is `session.usage`.